**Install steps for Claude for Healthcare?**

It takes two commands, run in this order:

```
/plugin marketplace add anthropics/healthcare
/plugin install healthcare@healthcare
```

The first adds Anthropic's anthropics/healthcare repository as a plugin marketplace, and the second installs the `healthcare` plugin from it. One install brings in the whole bundle of skills for payer, provider, pharma, research and general engineering work, and each skill loads only when it is relevant. Keep in mind that the plugin is experimental and provided as-is for evaluation against test or sandbox systems, not validated for clinical use.